The removal commands for a Claude Enterprise MCP tunnel follow a few defaults unless a step says otherwise. Helm commands use `values.yaml` and the name `mcp-tunnel`. An install with another install name uses that name in place of `mcp-tunnel` in each of its steps and commands. Docker Compose commands run in the install's deployment directory. Installs managed by Argo CD or `kubectl apply`, including Kustomize, follow the Helm instructions wherever their tool has none of its own.